**Q: I assumed the MCP sampling deprecation only covered the createMessage types. `ModelPreferences` and `ToolChoice` are safe, right?**

No, they are deprecated as well. Sampling lets a Model Context Protocol (MCP) server request LLM completions from the client, and SEP-2577 (created 2026-04-14) deprecates its supporting types along with the request types. The tool-use and model-selection types on the list are:

- `ToolChoice`, which controls model tool selection during sampling
- `ToolUseContent`, the tool use content block in sampling messages
- `ToolResultContent`, the tool result content block in sampling messages
- `ModelPreferences`, the server's preferences for model selection
- `ModelHint`, hints for model selection

Being deprecated means that each type carries an `@deprecated` annotation while staying in the schema and functional during the deprecation period. As an alternative, SEP-2577 notes that servers can integrate directly with LLM provider APIs.